Claude Opus 5.6, Claude Sonnet 5.6, Claude Fable 5.2, Claude Mythos 5.2 and Claude Mythos 5.1 are the exceptions to a rule about `prefix_mismatch_behavior`. On other models, a request that leaves the field unset might or might not get the preserved-thinking 400, the error for history edited ahead of a replayed thinking block. A harness whose edits went unnoticed can therefore begin returning 400s. Fix the edits, or set the field explicitly. Bedrock and Vertex add a condition: the 400 applies to accounts and projects that first used Claude there on or after August 31, 2026, while earlier ones might or might not get it.